# MCP tunnels in the Anthropic Terraform provider

An MCP server running inside a private network can be made reachable to Anthropic through an MCP tunnel. The Anthropic Terraform provider, which is in public beta, represents such a tunnel with the `anthropic_beta_tunnel` resource. The feature is not open to every account: tunnels work only for organizations that Anthropic has enabled.

## How traffic finds a tunnel

Routing depends on hostnames. Each tunnel has a read-only `domain` attribute, a hostname that Anthropic assigns. When the host of an MCP server URL is a subdomain of that `domain`, the URL goes through the tunnel.

A matching hostname alone does not get traffic through. Until a tunnel has a certificate, it refuses MCP traffic. Certificates are a separate resource in the provider, `anthropic_beta_tunnel_certificate`.

The `domain` is globally unique. It is also never reused, and that remains so after the tunnel has been archived, so no later tunnel receives a hostname that an earlier one held.

## What else the tunnel reports

Three more read-only string attributes describe the tunnel's identity and history:

| Attribute | Meaning |
|---|---|
| `id` | The tunnel's unique identifier, which begins with `tnl_` |
| `created_at` | When the tunnel was created, as an RFC 3339 datetime string |
| `archived_at` | When the tunnel was archived, as an RFC 3339 datetime string; null if it is not archived |

A null `archived_at` therefore means the tunnel has not been archived. It says nothing about whether the tunnel accepts MCP traffic, which depends on the certificate.